# Self-check: the Agent SDK workshop

These questions cover Anthropic's workshop on the Claude Agent SDK's Python API.

**1. You want to log activity without the model knowing. Is that a tool or a hook?**
It is a hook, a callback that the SDK triggers on lifecycle events and that stays invisible to the model. Logging, blocking, guardrails and context injection are its uses. A tool is listed for the model, which chooses mid-turn to call it, and it provides a capability that the agent needs.

**2. `ENABLE_MEMORY` is off. Will the agent understand a follow-up question?**
Yes. While connected, `ClaudeSDKClient` keeps the conversation history, so within-session memory works at every workshop stage. The setting adds cross-session memory in Stage 3, meaning that preferences survive closing the terminal, which takes a persistence layer.

**3. Which parts make up Stage 3's memory system?**
There are two. A tool lets the model decide what is worth saving, and a hook automatically places the saved memories into each new conversation.

**4. Why do the tools return fake data, and what changes in production?**
Mock data keeps the session on SDK patterns instead of credentials and integrations, and it avoids third-party APIs that flake, rate-limit or change. A tool defined with the `@tool` decorator has the same contract either way. You replace the mock implementation with a real API call, and the agent code stays as it is.

**5. How do you try another model?**
Set `MODEL` in `config.py` to a model ID that your API key has access to. The default, `claude-sonnet-4-6`, is fast and cheap. `claude-opus-4-6` gives the highest quality but is slower and pricier, and `claude-haiku-4-5` is the fastest and suits sub-agents.